A city public works department tracks repair jobs in a system that its own developers built. Supervisors export job lists and paste them into Claude every morning, and Hana, the administrator, wants Claude to reach the system directly.

Claude for Government supports this with a custom connector, a link from Claude to a system of the agency's own. In the web portal, Hana selects Add connector on the Connectors card. She names the connector, enters the server's address, and chooses how Claude authenticates.

Next, Discover tools asks the server which tools it offers. This depends on her browser being able to reach the server. If it can't, she adds the tool names by hand on the next step. She then chooses the products under Apply to, switches off unwanted tools under Tool policy, and saves the connector.